Clear context is a prompting practice for the Claude API's text editor tool (`str_replace_based_edit_tool`), which lets Claude view and modify files. A request to fix or modify code should say which files to examine or which issues to address, because that helps Claude identify the right files and make appropriate changes. "Can you fix my code?" is the less helpful form. A better prompt reads "There's a syntax error in my primes.py file that prevents it from running. Can you fix it?"